**Designing products, with senior engineers for the final stretch**

One division of labor described by an Anthropic employee has a former seller designing products while senior engineers help carry them to completion. He put it with a qualifier, saying he was "almost able to design more products and have senior engineers help me implement to the final stretch." He tied this to the technical barrier dissolving, and said he could "augment and do more things." The remarks, published June 5, 2026, belong to Jared Sires, who moved from account executive to go-to-market product manager at Anthropic.